A reader used to seeing Mythos paired with Fable, as happens in the system cards for versions 5, 5.1 and 5.2, will find no Fable model named in the title or link for Claude Mythos Preview. That model is documented alone, at https://www.anthropic.com/claude-mythos-preview-system-card. The document there is the Claude Mythos Preview System Card, Anthropic's detailed documentation of that one model.